**Q: My client lost its connection while a Claude Managed Agents session was paused waiting on my tools. Now that I'm back, how do I find out what it's waiting for?**

Find the latest `session.status_idle` event and read its `stop_reason.event_ids`. That field lists the calls your client needs to answer. With async tools there is a caveat: the latest idle event might not list a waiting call, so the list can be incomplete.

Before acting on a listed custom tool call (a tool your application executes), check its state. Skip it if its thread has terminated or if it already shows a result that you didn't send. If it shows `ask`, look in the session's events for your own earlier `user.tool_confirmation`, because an approved call still shows `ask`.